A developer opening the Claude Console to find Anthropic's hosted agent offering, the one where Claude works in an isolated container with file system access, bash execution and web search, should look for a section devoted to it. That part of the Console belongs to Claude Managed Agents, the APIs for building agents and deploying them at scale.